**Why the name is Claude Data**

Companies use their data in ways that are broader than dashboards, and Anthropic gave that as its reason for renaming a product when it reached general availability on November 10, 2026. The product had started as an October beta for asking quick questions of company data held in tools such as Amazon Redshift, BigQuery, and ClickHouse. It was called Claude Dashboards during that beta and is now Claude Data.